A help desk technician at an architecture firm gets three tickets in an hour. Each tester says the new automatic choice that their admin announced isn't in Claude's model list.

The missing entry is "auto," the option for the model router, a beta feature for Enterprise plan organizations that picks a model and effort level per chat. It exists only in the unified Claude experience, not in the separate chat and Cowork products or Claude Code. After the router is enabled, there are three things to check. First, Efficient mode must be off, since members whose role has it on don't get Auto. Second, under Organization settings > Members, the users should be testing with a "Custom" role. Third, the users should reload Claude, so the technician asks all three to do that after the router has been enabled.